**The `name` field in plugin.json**

`name` is the only required field in `plugin.json`, the manifest of a Claude Code plugin stored in `.claude-plugin/`. According to Anthropic's `plugin-structure` skill, the value must use kebab-case (lowercase with hyphens), must be unique across installed plugins, and must contain no spaces or special characters. The skill offers `code-review-assistant`, `test-runner` and `api-docs` as example names.

```json
{
  "name": "plugin-name"
}
```